**Writing a test suite and I want a cold cache before each run. Where's the purge or reset option for Claude's cached prompts?**

There isn't one. Prompt caching on the Claude API offers no way to clear the cache manually, so your test setup cannot delete an entry on demand.

Entries go away through expiry: a cached prefix (the part of a prompt stored via `cache_control`) expires automatically after a minimum of 5 minutes of inactivity. Two details affect testing. Five minutes is a floor, so removal may come somewhat later. And every use of the cached content refreshes its lifetime, so repeated runs that read the same prefix keep it alive. Check `cache_read_input_tokens` in the response to see whether a given run was served from the cache.